**The idle event never came, but a tool call is pending**

In a Claude Managed Agents (beta) session with async tools, this is expected behavior. The agent may continue working while a call waits for your answer, and the session only reports waiting calls through an idle event after it has nothing else to do. Treat the arrival of `agent.custom_tool_use`, `agent.tool_use` or `agent.mcp_tool_use` as the moment to respond. The idle event, if it does come, is `session.status_idle` with the unanswered calls in `stop_reason.event_ids` and a stop reason of `requires_action`.